Half of Anders's data team uses both Claude Code in the terminal and Claude Desktop on the company's provider. He wants those machines to follow his Enterprise Admin Console and reject other organizations without breaking the desktop app.

For such computers, the managed settings contain `forceLoginOrgUUID` together with `parentSettingsBehavior`:

```json
{
  "forceLoginOrgUUID": "xxxxxxxx-xxxx-xxxx-xxxx-xxxxxxxxxxxx",
  "parentSettingsBehavior": "merge"
}
```

He omits `enforceAnthropicSignIn` and `requiredMinimumVersion`, because either can stop the sessions that Claude Desktop starts. The result has a limit: the computer refuses other organizations, but it doesn't require the developer to sign in. The `"merge"` line is needed because, without `parentSettingsBehavior`, Claude Code ignores the settings that Claude Desktop passes to its sessions, and that includes the sandbox for Code sessions.